Every consultant at a small advisory firm pastes the same brand notes into a chat before asking Claude for a deck, and the results drift. The firm's designer has already packaged the house look, plus a second look for events, as plugins.

In Claude Desktop on 3P (the third-party deployment), the administrator lists those plugins in `artifactsDesignSystemPlugins`, a string array called "Design systems" in the app and available since version 5.11492.0. It names the plugins that Claude may use as design systems in Design and Slides. Each entry is written as `name@marketplace`, and the first is the default:

```json
{
  "artifactsDesignSystemPlugins": [
    "house-style@firm-plugins",
    "event-style@firm-plugins"
  ]
}
```

The list has no effect until Artifacts (`artifactsEnabled`) is on together with Design, Slides, or both. Each plugin's marketplace must also be added to Plugin marketplaces and pinned there.